Empathy is required in a conversational chatbot, and such a chatbot should be grounded in content you own and backed by a team able to run the editorial process. David-Alexandre Jost said the Epilepsy Foundation wanted to make that case at a conference, drawing on its Claude-powered assistant Sage. Separately, he hoped for a panel seat at a different conference covering how to audit a chatbot's iterative improvement with observability. The empathy panel would take place in December, provided that the Foundation's submitted abstract was accepted by the American Epilepsy Society.